**`skills` in a Claude Agent SDK `AgentDefinition`**

The optional `skills` field holds an array of skill names. When the subagent starts, those skills are preloaded into its context. There is a cap: only the first 32 distinct names in the array are preloaded. Omitting a skill from the list does not lock the agent out of it, because unlisted skills can still be invoked through the Skill tool. The skill name below is a placeholder.

```python
from claude_agent_sdk import AgentDefinition

agent = AgentDefinition(
    description="Handles database migrations.",
    prompt="You are a database migration specialist.",
    skills=["my-skill"],
)
```